The Productive connector for Claude has two capability areas about an agency's staff. Under resourcing, it can view team bookings, time off and service allocations. Under people and organization, it can look up people, teams, roles and reporting structure. The marketplace listing uses the verbs "view" and "look up" for these areas of the Productive agency management platform.